The Minutes Calculation for Billing guide in the partner-built Zoom plugin for Claude (repository anthropics/knowledge-work-plugins) opens its list of accurate-tracking practices with webhooks. Webhooks are event notifications, such as `meeting.started` and `meeting.ended`, that arrive at the developer's own endpoint. The guide recommends them for real-time tracking of Zoom SDK usage minutes and describes them as "More accurate than periodic API polling".